**We haven't hooked up any legal research service yet. I assume Anthropic's `ip-legal` plugin still runs, just with less checking of citations?**

Correct. The IP Counsel Plugin (`ip-legal`) in the claude-for-legal repository works with or without a research tool, and it does more of the verification for you when one is connected. Its README still advises connecting a research tool first, because the citation guardrails depend on it. Without one, two things happen. Every citation carries the tag `[verify]`, and the reviewer note that sits above each deliverable records that the sources weren't verified. CourtListener and Descrybe are legal research connectors that ship with the plugin.